A subtitle-editing service has signed a film distributor and must register it before making Claude calls on its behalf. The developer wonders how to tell Anthropic that this client qualifies.

One Python call creates the client's user profile and marks it as eligible for Enterprise Frontier Safeguards (EFS), which is in beta (Preview on Google Cloud), on Claude Models on Google Cloud (Google managed):

```python
client = anthropic.Anthropic()

profile = client.beta.user_profiles.create(
    name="Example Film Distribution",
    policy_attestations={
        "efs_edc_20261119": {
            "type": "list",
            "eligibility_list_id": "elst_011CZkZEw1jJdr7oATSiWoB2",
        },
    },
    workspace_id="wrkspc_01JwQvzr7rXLA5AGx3HKfFUJ",
    betas=["platform-efs-attestation-2026-11-05"],
)

print(profile.id)
```

The `workspace_id` is the ID of the default workspace. The `elst_` value is the ID of Anthropic's eligibility list, which the platform downloads and matches the end customer against first. Had the distributor been absent from that list, the next step would be asking the Anthropic account team.